**Exit code 1 from a schema that doesn't compile in Claude Code**

A non-interactive `claude` run that quits with code 1 before the prompt executes, printing text such as `data/type must be equal to one of the allowed values`, was handed a schema that failed JSON Schema compilation. That text comes from the validator and points at the failing keyword or location, so it tells you what to repair before running the command again. Claude Code v2.1.205 and later place it after the second colon in the message `Error: --json-schema is not a valid JSON Schema: <diagnostic>`, which concerns the value of the `--json-schema` flag.